At a network security firm, an engineer building an analysis assistant has seen Claude Mythos mentioned and wants to know how the company gets to call it. The Mythos models have limited availability: only organizations verified through one of Anthropic's verification programs can use them. The Cyber Verification Program is one example. To request access, the firm applies to whichever program covers its use case.

Three models carry this restriction. Claude Mythos 5.2 is priced at $8 per million input tokens and $40 per million output tokens. Claude Mythos 5.1 and Claude Mythos 5 each cost $10 for input and $50 for output per million tokens. All three have a 1M-token context window and a 128K-token max output, so the newest version, Claude Mythos 5.2, is the cheapest with identical token limits.